**Decision guide: is a gap analysis needed at all?**

Step 1 of the reg-gap-analysis skill, part of the ai-governance-legal plugin in Anthropic's claude-for-legal repository, scopes a regulation with three questions: does it apply, when does it take effect, and what is actually new? The guiding rule reads, "Scope first; don't gap-analyze a law that doesn't apply."

**Which role does the company hold?** Many AI regimes place one set of obligations on the builder, the entity that develops or provides an AI system, and a different set on the deployer, the entity that deploys or uses it. Claude is told to research the company's role under each regime's own definitions. A regime's scope may also reach distributors or users, and it may carve out particular sectors.

**Is a threshold met?** Applicability can turn on revenue, user count, headcount, compute, model category or the size of the affected population.

**If the regulation clearly does not apply,** whether because of the wrong jurisdiction, a threshold not reached, the wrong sector, or the builder/deployer distinction, the analysis ends there. The skill gives Claude the wording to use: "Doesn't apply. Here's why: [reason]. No action needed."

**If it does apply, how much is new?** The skill observes that some laws described as new mostly restate existing principles, such as consumer protection, anti-discrimination and sectoral risk management, and apply them to AI. Others impose obligations that are new in substance. Claude's task is therefore to find the delta, the difference from what the company already does, and not to work through the law's full text.